To record where each claim element stands against each target, a patent chart assigns one state per cell from a list of eight. These are `anticipation`, `obviousness-combination`, `construction-dependent`, `needs-evidence`, `not-found`, `partial`, `mapped-doe` and `mapped`. Claude assigns them after finding evidence, quoting it and characterizing the mapping, as directed by the patent workflow of the `/claim-chart` skill in Anthropic's litigation-legal plugin.